A prompt string is the simplest and most common input in an eval of a Claude-powered app, and for many features it is the whole test case. It is not a mandatory format, though. The contents of a case are dictated by the flow's entry point, meaning the function, endpoint or script that takes user input and produces the output being measured. The builder finds out what that code consumes and gives each case exactly that, without forcing a schema on it.